**Telling when External Storage removal is irreversible**

After a delete begins removing Anthropic External Storage, the removal cannot be reversed and the storage can no longer be attached. Completing the removal takes another delete. External Storage here means a bucket in an organization's own cloud account that receives inference data from the workspaces it is attached to. Terraform users can detect this state through the Anthropic Terraform provider: the `anthropic_beta_external_storage` data source shows true for the Boolean `status.draining.removal_started`.